**Code review: turning off up-front thinking on Claude Sonnet 5.5**

A pull request for a ticket classifier, written with the Anthropic Python SDK against the Messages API, moves a call from Claude Haiku 5.5 to Claude Sonnet 5.5:

```python
response = client.messages.create(
    model="claude-sonnet-5-5",
    max_tokens=1024,
    thinking={"type": "disabled"},
    messages=[{"role": "user", "content": prompt}],
)
```

**Comment 1: the value doesn't match the model.** Claude Haiku 5.5 takes `"disabled"`, but Claude Sonnet 5.5 turns off thinking (its reasoning before an answer) with `"between_tools"`, at `high` effort or lower. Suggested change:

```python
response = client.messages.create(
    model="claude-sonnet-5-5",
    max_tokens=1024,
    thinking={"type": "between_tools"},
    messages=[{"role": "user", "content": prompt}],
)

for block in response.content:
    if block.type == "text":
        print(block.text)
```

**Comment 2: keep the filter on block type.** With `"between_tools"`, Claude Sonnet 5.5 skips up-front thinking, and this request has no tools, so only text comes back. Progress updates still arrive as thinking blocks under this value, though, so a version with tools shouldn't assume that every block is text.

**Comment 3: effort still matters.** With thinking off, Claude Sonnet 5.5 goes straight to its answer or first tool call and returns no reasoning blocks, but effort continues to govern the text and tool calls.

**Comment 4: confirm the goal.** The description says that users shouldn't see thinking text. If that is the only aim, leave thinking on and set `display` to `"omitted"` in the thinking configuration. That field can't be added next to `"between_tools"`, because `thinking` then takes no other field.